Kwame's team runs several agents on Claude Managed Agents for ticket triage and report drafting. Token use jumped this week, and he has been reading logs to guess which agent, and which setup, caused it.

The Claude API's beta endpoint `GET /v1/organizations/analytics/usage` has three filters for Managed Agents usage. `agent_ids[]` keeps usage incurred by sessions of specific agents, `deployment_ids[]` keeps sessions that specific deployments started, and `environment_ids[]` keeps sessions that ran in specific environments. Each has a matching breakdown: `group_by[]=agent_id`, `group_by[]=deployment_id` or `group_by[]=environment_id`.

```
GET /v1/organizations/analytics/usage?starting_at=2026-03-09T00:00:00Z&ending_at=2026-03-16T00:00:00Z&group_by[]=agent_id&group_by[]=deployment_id&group_by[]=environment_id
```

Once the heaviest combination shows up, Kwame can pass its IDs to the filters to narrow later reports. He needs a `read:analytics` API key or an Admin API key; organizations with HIPAA readiness enabled get a 400.